A payments startup runs an internal Claude agent that tests one package of its codebase on request. The developer considers what happens if a tool call arrives with no package name: his code would launch a background job with nothing to test.

In an async tool loop, a program that calls the Claude Messages API directly and runs slow tools in the background, the input is checked first. A call with missing or invalid input is answered without starting the work, through a `tool_result` block with `"status": "failed"`. In Python:

```python
package = tool_input.get("package")
if not isinstance(package, str):
    return {
        "type": "tool_result",
        "tool_use_id": tool_use_id,
        "content": "Missing input: package",
        "status": "failed",
    }
```

The `isinstance` check catches both an absent value and a value that isn't a string. Only a call that passes it is started and reported as running.